Someone watching a chat window may see a longer blank stretch after a change that was meant to speed things up. This can happen when a Claude API application supplies predictable tool results in the first user turn, since the first call may then think before producing visible output. The change is known as prefetching, and evaluating it involves three checks: the typical wait, the slow tail, and, where a person is waiting on it, time to first visible output.